`NamingConventionTest` is the test in the Anthropic C# SDK (anthropics/anthropic-sdk-csharp) that enforces a naming rule for public types placed in a namespace the SDK doesn't own. In practice that namespace is `Microsoft.Extensions.AI`, abbreviated MEAI. Such types carry an `Anthropic` prefix so they can't collide with types the namespace owner adds later. `AIContentCacheExtensions` is exempt from the check because it predates the convention.